`/ic-memo` and `/source` are two Skills that come with Anthropic's financial services plugins for Claude and can be used after the plugins are added:

```
/ic-memo [project name]
/source [criteria]
```

`/ic-memo` takes a project name and drafts an investment committee memo. `/source` takes criteria and sources deals based on them. Both can be invoked manually in a session by typing "/" or clicking the "+" button.